To print the complete history of an agent in Claude Managed Agents, a Java tool needs the agent ID and an ordinary for-each loop. An agent can have many versions, because an update that changes it adds a new version instead of editing the old one. The history is requested with the beta call `client.beta().agents().versions().list(agent.id())`, and the method that lets the loop cover every version is `autoPager()`.

```java
var history = client.beta().agents().versions().list(agent.id());
for (var version : history.autoPager()) {
    System.out.println(version.version());
}
```